Scientists and engineers who want to discuss how the Model Context Protocol (MCP) fits into their workflows have a dedicated community venue. That venue studies where MCP can be used in scientific and engineering work, drawing on what practitioners in research and industry report. It is chartered as an Interest Group rather than as a working group, and its name is the MCP Scientific Computing Interest Group.